Nobody changed a character, yet the control request came back reporting discarded reasoning. The team behind a lab-notebook assistant on Claude Fable 5.2 assumes that the test script is buggy.

The result points elsewhere. The script is the self-test of `drop_block_probe.py`, the Python probe for preserved thinking on the Claude API. Its second request replays a `thinking` block honestly, with the history unedited and the `thinking-binding-controls-2026-08-01` beta set, and should return `input_transformations: []`. The API compares the conversation as it was sent with the record in the block's `signature`, so a drop means that the history changed on the way.

Something in the request path is already editing it, such as a proxy, an SDK middleware or a serializer. The team stops measuring, treats this as its first finding, and records the responses to both the honest replay and the edited one.